`computer_toolset_20260801`, the computer use toolset that gives Claude desktop actions such as `screenshot` and `left_click`, has two exclusions on what else a request may declare. It can't appear in the same request as a `computer_20251124` entry, which is an earlier version of the computer use tool. It also can't share a request with another tool named `computer`.